"How enterprises are building AI agents in 2026," Anthropic's article of December 9, 2025, argued that the question for leaders in 2026 is not whether to adopt AI agents but how to scale them strategically. Anthropic said the transition requires purpose-built infrastructure and named three kinds: models optimized for coding and enterprise workflows, frameworks like the Agent SDK, and tools like Claude Code that help teams move from prototype to production faster.